If a request to `claude-opus-5-6` starts returning a 400 error right after you edit the tool that Claude uses for waiting, look at the properties you added. That entry, the async tools wait tool (`wait_20261101`) on the Claude Messages API, shares only one optional property with other tools, `cache_control`, besides having its own `max_wait_seconds`. Remove `strict`, `defer_loading`, `allowed_callers`, `eager_input_streaming` or anything similar, since each triggers the error. A model older than Claude Opus 4.8 rejects the wait tool with a 400 error even when the entry is correct.

```json
{ "type": "wait_20261101", "name": "wait" }
```